**Get Current Organization (Claude API)**

Get Current Organization is an endpoint of the Claude API. Its HTTP method is `GET` and its path is `/v1/organizations/me`. The endpoint retrieves information about the organization associated with the authenticated API key, which is the key used to authenticate the request. The path contains no organization ID. It ends in `me`, and the key on the request determines which organization is described.

```
GET /v1/organizations/me
```